**How do I pull Claude usage per user for one specific day? And can I get today's?**

Pass `date` to the Claude API's beta List User Activity endpoint, which is available on Claude Enterprise with a `read:analytics` key. The value is a UTC day written as YYYY-MM-DD, and it can be no earlier than 2026-01-01.

```
GET /v1/organizations/analytics/users?date=2026-02-10
```

Today's data usually isn't ready. Data typically arrives with a 1-day lag, although the lag varies by query. When you ask for a date that is too recent, the error names the latest day available, so you can retry with that. Recent numbers also aren't final: they may be revised by a few percent over the following days.